**To lift the org restriction for a while, I changed `forceLoginOrgUUID` to `[]` in our managed settings. Now people can't even launch Claude Code. Doesn't an empty list mean "allow all"?**

It has the opposite effect. When a managed source gives `forceLoginOrgUUID` an empty array, users who sign in with an Anthropic account can neither start Claude Code nor finish a login. The same happens with any value that is neither a string nor an array of strings. Those users get a message that names `forceLoginOrgUUID` and directs them to their administrator.

The state that lets any organization log in is the default one, with the key unset. One case differs: if a `policyHelper` emits a value of the wrong type, that helper's run fails instead.